Fixes that take little time to review can still go unprioritized at a startup, and so can small features meant to delight users. Among the eight startups interviewed by Michael Segner and Jacqueline Wibowo, many had handed this kind of work, described as "light and delight" features and papercut removal, to Claude in their Slack channels. The finding appears under the "Thread to PR" use case in the Claude Tag guide for startups, dated November 13, 2026.